**Described capabilities compared with listed tools: the Bitmovin connector**

The Claude marketplace page for the Bitmovin connector (claude.com/marketplace/plugins/bitmovin-connector) describes it in two ways. A short description states what users can do once the Bitmovin platform is connected to Claude, with player, observability, encoding, ads and more reachable in one place. A list of 24 tool names follows. The table sets the two side by side.

| Capability Bitmovin describes | Tools listed under a matching prefix |
|---|---|
| Analyze Observability data | Eleven `observability_` tools |
| Stream video with Player | Six `player_` tools |
| Manage Encoding jobs | `encoding_ask_bitmovin_encoding` |
| Run Stream Lab tests | `streamlab_createStream`, `streamlab_createStreamTarget`, `streamlab_deleteStream` |
| Get insights on ad performance | No listed name has an ads prefix |
| Manage support tickets | No listed name has a support prefix |

Four of the six described activities line up with a prefix of their own. Ad insights and support tickets are capabilities that Bitmovin claims in the description, although neither word appears in a listed tool name.

The comparison also runs the other way. Three listed tools concern documentation, a subject the description does not mention by name: `general_docs_ask_bitmovin_docs`, `general_docs_fetch_docs_page` and `general_docs_search_bitmovin_sdk_examples`.

Group sizes vary widely. Encoding has a single tool, the documentation and Stream Lab groups have three each, Player has six, and Observability has eleven.